# Midnight Galaxy: A Theme in Anthropic's theme-factory Skill

Anthropic's GitHub repository anthropics/skills collects skills for Claude. A skill is a folder of instructions, scripts and resources that Claude loads dynamically to improve performance on specialized tasks. One of these folders is theme-factory, and among its files is `skills/theme-factory/themes/midnight-galaxy.md`, which defines a theme named Midnight Galaxy.

The file opens with a one-sentence summary of the theme: "A dramatic and cosmic theme with deep purples and mystical tones for impactful presentations." Three parts follow that sentence: a color palette, a typography specification and a list of recommended uses.

Four colors make up the palette, and each has a name and a hex code. Deep Purple is `#2b1e3e`, Cosmic Blue is `#4a4e8f`, Lavender is `#a490c2` and Silver is `#e6e6fa`. Deep Purple and Lavender are the two purple-named entries, and Cosmic Blue and Silver complete the set.

Typography in Midnight Galaxy stays within one typeface name. Headers are set in FreeSans Bold, while body text is set in FreeSans. The theme file records this as a short Markdown list:

```markdown
## Typography

- **Headers**: FreeSans Bold
- **Body Text**: FreeSans
```

A presentation built to the Midnight Galaxy definition therefore draws on four named colors and two font settings.